# Code review: raising effort mid-conversation on Opus 5.5 (Python, Claude API)

The change under review handles several insurance claims in one cached conversation. Routine claims run at low effort, and a hard claim gets high effort.

**Submitted**

```python
effort = "high" if hard else "low"
extra = {"output_config": {"effort": effort}}
history.append({"role": "user", "content": claim_text})
```

**Comment 1: the goal is reasonable.** Effort governs how many tokens the model spends on thinking, text and tool calls. Under adaptive thinking, Opus 5.5 chooses how much to think and effort steers it. Running easy claims at low means fewer tokens and calls, so the full response finishes sooner, although tokens still stream at about the same rate and some capability is traded away.

**Comment 2: this version breaks the cache.** Changing the top-level `output_config.effort` between turns invalidates cached messages. Leave the top-level value fixed and announce the new level in a system message whose content is empty, which keeps the prompt cache.

**Suggested**

```python
EFFORT_BETA = "mid-conversation-output-config-2026-07-01"

if hard:
    history.append({"role": "system", "content": [], "output_config": {"effort": "high"}})
history.append({"role": "user", "content": claim_text})
extra = {"betas": [EFFORT_BETA], "output_config": {"effort": "low"}}
```

**Comment 3: check compatibility before reusing this on another model.** The per-message form is available on all 5.5 models with adaptive thinking. It does not work with Haiku 5.5's thinking off, and it does not work with Sonnet 5.5's `between_tools`.

**Comment 4: do not carry Opus 5.5 assumptions elsewhere.** Medium is the default for Opus 5.5, so `"low"` here is a step below it. Other models and generations differ in which effort levels they offer and which is the default.